A lint rule in a SQL query assistant's codebase forbids changing anything in an ongoing conversation's request except appending messages. It was written to keep earlier reasoning valid, and now it blocks a pull request that moves chats from `claude-opus-5` to `claude-fable-5-1`.

The rule is too broad. On the Claude API, the prefix check of preserved thinking asks whether the conversation before a replayed `thinking` block is unchanged. The request's `model` field is outside the conversation record, so a new value there is no edit, and a model switch alone never fails the prefix check. The rule can exempt `model`.

A switch answers to a separate test, the model check, which decides whether the new model reads the earlier blocks. Here Claude Fable 5.1 reads Claude Opus 5's thinking: the blocks are kept, counted in input tokens, and `input_transformations` is `[]`.